Two founders disagree about why their company files patents at all. One wants rights to assert against others, and the other only wants room to keep shipping. Their answer changes how `/ip-legal:invention-intake`, a skill in Anthropic's claude-for-legal repository, treats each idea. The skill reads a patent filing strategy from the company's practice profile and describes four kinds. Offensive means building an assertion portfolio, which is the first founder's aim. Defensive means filing to protect freedom to operate, which is the second founder's aim. The other two are hybrid and licensing-revenue. According to the skill, this strategy determines the strategic-value bar, the standard an invention is held to in the screen for strategic value. Claude is told to read the recorded strategy before it reads the invention disclosure.